A fence contractor once received a quote drafted from a national per-foot average and spent her evening redoing every line, because she had no idea where the total came from. She wants proposals she can check quickly.

The proposal-builder skill in Anthropic's small-business plugin, published in the GitHub repository anthropics/knowledge-work-plugins, addresses this in its pricing method reference. It tells Claude to price from what this owner has actually charged: not from a general estimate, not from an industry average, and never from a plausible-sounding number.

The reference gives its reason. An owner can sanity-check a price in ten seconds if she can see what it was based on. A number that appeared from nowhere cannot be checked, so she rebuilds the whole thing by hand, which is the work the skill was supposed to remove.